**`ubuntu-24.04-firewall` in anthropics/claude-code**

`ubuntu-24.04-firewall` is a GitHub-hosted runner that filters a job's outbound network traffic. In the anthropics/claude-code repository, GitHub Actions jobs that call Claude select it with this line:

```yaml
runs-on: ubuntu-24.04-firewall
```

The repository's `CLAUDE.md`, its guidance for coding agents, calls this protection the egress-firewall runner and lists it first among three hardening measures. It also gives a direct instruction: "Do not move a job that calls Claude to another runner."